Betty Woods, Scaled Success Lead for Global Programs at Miro, was afraid early on to connect her Google Drive or Gmail to Claude Cowork. She worried about accidentally deleting something or sending an email she didn't mean to send, and she told Anthropic the fear delayed workflows she could have built sooner. Her concerns vanished once she read how the permissions were structured. In her words, "You pick which folders and tools Claude can reach, and it can't touch anything outside that."